**Why a token script can't see `MY_REGISTRY_TOKEN`**

A script that reads `MY_REGISTRY_TOKEN` or `ANTHROPIC_API_KEY` from its environment may find the variable gone when Claude Code runs it as a plugin's `headersHelper` (v2.1.238 or later). Whether that happens depends on where the command is declared. In user settings, a `--settings` file, or managed settings, nothing is removed this way. In a `marketplace.json` entry, a project's `.claude/settings.json`, or its `.claude/settings.local.json`, all variables with credential-like names are stripped, using the rule that also governs an MCP `headersHelper`. Such a script should load its secret from a file or credential store.